Explaining a change in a product metric involves locating the anomaly, cutting the data into segments until the driver shows, and writing up what happened. Claude Cowork users do not have to build that sequence from scratch, because the Product Management plugin includes a skill organized this way. That skill, which delivers trend analysis and actionable insights on product metrics, is `/metrics-review`.